**The Model and Environment settings in Claude Tag**

Model and Environment are two per-scope settings in Claude Tag, where a scope is a Slack channel, a workspace, or the whole organization. Model chooses which Claude model handles sessions in that scope. Environment chooses which cloud environment the scope's sessions run in. Both are among the admin controls at `claude.ai/admin-settings/claude-tag`, most of which need the Owner role or, on the Enterprise plan, the **Claude Tag Admin** permission.